How long should a setup token stay valid on a Claude Enterprise MCP tunnel that uses the **Setup token** option? Only until setup passes. The running stack has no further use for it, while its holder keeps the ability to add a certificate authority (CA) to the tunnel or revoke one until revocation or expiry. An Owner ends that ability from the tunnel's page, in the **Setup tokens** section.